**Encryption keys list in the Claude Console**

**Encryption keys** is the part of the Claude Console's Data retention page where you register a customer-managed key with Anthropic for Enterprise Frontier Safeguards (EFS, beta) on Claude Platform. The key itself isn't generated there. You first create it in your own key management service, and then you register it with **Organization** selected at the top of the page. Workspaces can't pick the key until both actions are done.